**Earlier versions of a server-managed configuration keep secrets**

A server-managed configuration for Claude Code, edited by Owners of a Claude for Teams or Claude for Enterprise organization in the claude.ai console, has earlier versions that retain what they contained. Removing a secret from the current configuration therefore doesn't erase it, because the secret stays in those earlier versions. Rotate the secret as well as removing it.